**Reading Claude's words out of a Python response**

To see what Claude actually wrote, or to find the exact spot where a reply stopped after reaching its `max_tokens` output limit, a Python program has to get past the message object and down to the string inside it. Provided the first content block of the response is a text block, the Anthropic Python SDK exposes that string as `message.content[0].text`.

```python
import anthropic

client = anthropic.Anthropic()
message = client.messages.create(
    model="claude-haiku-4-5",  # legacy Claude Haiku 4.5
    max_tokens=4096,
    messages=[{"role": "user", "content": "Please write a story about a lion."}],
)
print(message.content[0].text)
```